**Q: I heard Anthropic uses Claude Tag for its own data questions and it handles most of them. True?**

That matches what Anthropic reported in its November 2026 Claude Tag guide for startups, with a limit on scope: the figure covers one of its data channels over a month. In that channel, Claude Tag, which teammates reach by tagging @Claude in Slack, answered more than 75% of the questions people posted, typically within a minute or two. Anthropic says that in its setup Claude Tag works from governed data and uses the same definitions its analysts use. Those definitions are kept in a versioned repo, and Claude re-reads that repo in every conversation.